**Q: Every API I've used starts with "generate a secret, paste it somewhere, replace it periodically." Is that unavoidable with Claude?**

No. Three of the four Claude API authentication methods skip that cycle. Each gives your code a short-lived access token for one workspace, so you have no key to create, copy, or rotate:

- **CLI sign-in**, using `ant auth login` on your own computer.
- **Workload Identity Federation**, for CI or a server or cluster that has an identity provider.
- **App Attest**, for iOS and macOS apps.

The routine you describe belongs to the fourth method, the Developer API key, which is a secret that you create and send with each request. It fits a server with no identity provider or a tool that asks for a key.